**When an organization turns off Claude Code commands**

An organization can switch off certain Claude Code commands for its users through policy. Someone who runs one of them then sees the command's name followed by `is disabled by your organization's policy`, which Claude Code treats as a command-line error. That message appears for three commands: `/feedback`, as in `/feedback is disabled by your organization's policy`, and likewise `/bug` and `/share`.